Stack and heap are the two memory modes that the Zoom Video SDK for Windows defines for raw data. In C++ the stack mode is written `ZoomVideoSDKRawDataMemoryModeStack` and the heap mode is written `ZoomVideoSDKRawDataMemoryModeHeap`. The partner-built Zoom plugin's Windows API reference, found in the anthropics/knowledge-work-plugins repository on GitHub, declares the stack value first. Both are members of the enum `ZoomVideoSDKRawDataMemoryMode`.

```cpp
ZoomVideoSDKRawDataMemoryMode mode = ZoomVideoSDKRawDataMemoryModeHeap;
```